When people in a Claude Team or Enterprise organization want to send an artifact link that anyone can open, the control that permits it is External sharing, found in Organization settings > Artifacts. The same control explains why old public links may suddenly fail: with it switched off, links handed out earlier stop opening, and they work again only after it is switched back on. Individually allowed artifacts are unaffected by that shutoff.